An operations engineer comes in to find that last night's federated training run ended early with the status EXECUTION_EXCEPTION. The week before, another run had lost some of its clients partway through. He wants to know the cause before starting anything again.

For jobs in NVFLARE (NVIDIA FLARE), the NVIDIA FLARE plugin in the Claude marketplace includes `nvflare-diagnose-job`. The skill is meant for cases where a user asks why a reported job failure signal occurred. Its description lists these signals: the job

- failed
- stalled
- timed out
- lost clients
- ended with EXECUTION_EXCEPTION
- produced suspicious errors

Both of his incidents appear on that list, so he reports the signal he saw and asks why it happened. The plugin's optimization skill, `nvflare-autofl`, would be the wrong choice here, because its description says not to use it for diagnosis-only work.